**Q: Isn't a security chief's whole job to drive AI agent risk down to zero before anyone is allowed to use agents?**

Not in the view of Jason Clinton, Deputy CISO (chief information security officer) at Anthropic. In Anthropic's enterprise guide to securing coding agents, dated November 23, 2026, he is quoted as follows: "A CISO's responsibility in the age of agentic AI is not to achieve zero risk. Instead, our jobs are to make agentic risk legible and bounded. This way, we can deliberately accept what we can manage, so the business moves on our terms instead of around us." His goal is risk that leaders can see and limit, so that accepting the manageable part is a deliberate choice.